Passing a Bedrock bearer token in code, rather than through the environment, is one of two options in Anthropic's Java SDK. The token and region go into `BedrockBackend.builder()` through `apiKey` and `region`:

```java
import com.anthropic.bedrock.backends.BedrockBackend;
import com.anthropic.client.AnthropicClient;
import com.anthropic.client.okhttp.AnthropicOkHttpClient;
import software.amazon.awssdk.regions.Region;

void main() {
    AnthropicClient client = AnthropicOkHttpClient.builder()
        .backend(BedrockBackend.builder()
            .apiKey("your-bearer-token")
            .region(Region.US_WEST_2)
            .build())
        .build();
}
```

The other option sets `AWS_BEARER_TOKEN_BEDROCK` and uses `.backend(BedrockBackend.fromEnv())`. Either client reaches Claude on the `bedrock-runtime` endpoint. For models numbered 4.6 or lower, pin the last major SDK version before API version `2026-10-21`, since those models can return a 400 error for that version.